# Version notes for planning a Claude apps gateway upgrade

**An old database can be a reason to upgrade the gateway.** When PostgreSQL is older than the gateway version supports, the log says `Postgres <version> is below the supported floor`, and the gateway stays up. Upgrading the database is the general fix. On PostgreSQL 11, 12, or 13, upgrading the gateway to meet the PostgreSQL requirement is an alternative.

**v2.1.260 or later provides `oidc.scope_on_refresh`.** Setting it to `true` makes the session refresh request ask for the `openid` scope again. Some identity providers, Okta among them, include an id_token (the token carrying the user's claims) in a refresh response only when asked. PingFederate behaves the same with or without the key, and the setting to enable there is **Return ID Token On Refresh Grant**, found under **Applications > OAuth > OpenID Connect Policy Management**. Until failed refreshes are fixed, raising `session.ttl_hours` is a stopgap that comes with a deprovisioning tradeoff.

**v2.1.354 or later uses a different TLS key exchange.** The gateway opens TLS connections with P-384 in place of X25519. A server or proxy that closes or ignores such connections makes the gateway exit at startup with `SSLV3_ALERT_ILLEGAL_PARAMETER`, `outgoing request timed out after 3500ms`, or `Client network socket disconnected before secure TLS connection was established`. Have this environment variable ready, since adding it to the gateway restores X25519:

```bash
CLAUDE_GATEWAY_KEY_EXCHANGES=X25519MLKEM768:X25519:P-256:P-384:MLKEM1024
```